**Q: Can I kick off a Render deploy from Claude and then check on it?**

You can do both. Render's official MCP server, available in the Claude marketplace as the Render connector, can trigger deploys and inspect them. The tools involved are `trigger_deploy`, `list_deploys` and `get_deploy`. Because the server works through natural language, you ask the AI app or agent to start a deploy or look at one, and the request applies within the Render workspace you selected.